**My loop has always written `is_error: false` on successful tool results. Surely I can keep that and just add `status: "running"` for async calls, since they don't contradict each other?**

You can't. On the Claude API, a `tool_result` block may carry `status` or `is_error`, never both, and the values make no difference. Even a harmless-looking pair such as `is_error: false` with `status: "running"`, or `is_error: true` with the equivalent `status: "failed"`, breaks the rule. Change your code to omit `is_error` whenever it sets `status`. A running result, which marks a custom tool call as async, then looks like this:

```json
{
  "type": "tool_result",
  "tool_use_id": "toolu_01",
  "content": "Started job 12. The tests are still running.",
  "status": "running"
}
```